**Curious about the mechanics: under ZDR, does the gap between a paused request and the one that resumes it count as extra retention?**

It doesn't. With Resumable Messages, a beta feature of the Messages API, a long turn can pause and return a resumption token. Your application keeps that token and later sends it back along with the complete blocks, and Claude continues from where it stopped. Because you are the one holding the token, the pause adds no retention under zero data retention (ZDR).

The model's own data retention requirements still apply. Message threads and Message Batches also remain ineligible for ZDR, with or without Resumable Messages.